**Q: What happens when launch-review spots an AI component in a launch?**

The launch-review skill, part of the product-legal plugin in Anthropic's claude-for-legal repository, gives Claude two instructions for that case. It should flag the AI component, and it should then run a triage command from `ai-governance-legal`, passing the feature being launched:

```
/ai-governance-legal:use-case-triage [feature]
```

The triage runs alongside the framework walk, the category-by-category check of the launch. According to the skill, category 8 of its default framework handles the detail, and the purpose of the early flag is to ensure that the AI review is never skipped, even if the PRD (product requirements document) is vague.